# Decision Guide: Which Zoom Bot Should You Build?

The Zoom plugin in the partner-built part of anthropics/knowledge-work-plugins helps choose between two bot designs in its Meeting SDK Bot (Linux) guide: a Meeting SDK bot, which joins as a visible participant, and an RTMS bot, which observes invisibly in read-only mode. The questions below follow the guide's recommendations.

**Must the bot act in the meeting?** Sending chat messages or reactions calls for a Meeting SDK bot, since an RTMS bot cannot interact. If observing or transcribing is the whole job, the guide points to RTMS.

**Do you need control over recording?** Local, cloud and raw recording are all available to a Meeting SDK bot, and needing local recording control is one of the guide's reasons to pick it. An RTMS bot has no recording control, although it does receive audio, video, text, share and chat over a WebSocket. The Meeting SDK bot gets raw audio, video and share through the SDK.

**Should participants see the bot?** Choose the Meeting SDK to appear in the participant list, and RTMS for invisible operation.

**Whose meetings are they?** The guide suggests the Meeting SDK for your own meetings and RTMS for external ones.

**How tight are resources?** The full SDK uses more and suits interactive bots, recording and moderation. RTMS is WebSocket-only, uses less, and suits passive transcription and analytics.

Raw recording with the Meeting SDK depends on an account setting. If `CanStartRawRecording()` returns an error, an admin enables "Allow access to raw data (audio, video, sharing) for Meeting SDK" under Admin → Account Settings → Meeting → In Meeting (Advanced), which requires a "Raw Data" entitlement from Zoom support.